Not everything learned in a Claude Code session should end up in CLAUDE.md. A one-off fix that is unlikely to recur is to be left out, and so is information that is obvious. Verbose explanations are ruled out as well. Claude is given these three exclusions for the moment when it drafts CLAUDE.md additions under `/revise-claude-md`, the session-learnings command in Anthropic's claude-md-management plugin.